**More complex work with intellectual property protected**

Taking on more complex tasks and delivering greater impact, while keeping GitLab's intellectual property (IP) private and protected, is the outcome that Taylor McCaslin, GitLab's product lead for AI and ML tech, described in an Anthropic case study. McCaslin credited it to a tool that felt to team members like an extension of their work and expertise. That tool was Claude, which GitLab used under the Claude Enterprise plan.